# Editorial Review: A Draft Summary of the AI Fluency Index

A colleague drafted three sentences about Anthropic's AI Fluency Index, the February 2026 study of Claude.ai conversations. Comments follow each one.

> "Iteration means sending Claude lots of messages."

The definition is narrower. Iteration and refinement means building on previous exchanges to refine one's work, as opposed to accepting Claude's first response and moving on to a new task. Add the headline number too: iterative conversations averaged 2.67 additional fluency behaviors, about twice the non-iterative rate of 1.33.

> "Iteration mainly goes with better instructions."

Instruction-giving behaviors were indeed more frequent. With iteration versus without, goal clarification ran 54.5% to 30.9%, providing examples 44.4% to 21.8%, and specifying a format 32.4% to 16.1%. The word "mainly" is wrong, though, because the pattern was especially pronounced for evaluating Claude's outputs. Iterative conversations were 5.6x more likely to include users questioning Claude's reasoning (17.9% vs 3.2%) and 4x more likely to include users identifying missing context (22.8% vs 5.7%). Lead with those.

> "Most conversations produced artifacts, and users left the details to Claude."

Both halves need correcting. Artifacts, which include code, documents, interactive tools and other outputs, featured in 12.3% of the sample. Users in those conversations were more directive than in non-artifact ones: goal clarification was higher by 14.7 percentage points, format specification by 14.5, providing examples by 13.4 and iteration by 9.7.

**Suggested rewrite:** "In Anthropic's February 2026 sample of Claude.ai conversations, those in which users refined Claude's earlier responses showed roughly double the other fluency behaviors, with especially pronounced differences in questioning reasoning and spotting missing context. In the 12.3% that involved artifacts, users gave Claude more direction."